Not every session-creation failure pauses a scheduled deployment in Claude Managed Agents (beta). An archived environment or vault does pause it. A run that can't have async tools, which `async_tools: {type: "enabled"}` gives each run's session, leaves the cron schedule active, so the same failure can return at later occurrences. When it keeps returning, the remedy is to update the deployment with `async_tools: {type: "disabled"}`. The error type that identifies these failed runs is `session_creation_rejected_error`.